An app's window and window procedure (WndProc) stay untouched when it hosts video from the Zoom Meeting SDK for Windows in Custom UI mode. The reason is that the SDK draws into child windows of its own, created inside the parent window, using its own Direct3D pipeline. On this basis the Custom UI architecture page in the Zoom plugin for Claude states plainly: "This is NOT 'HWND hijacking.'"